**A mod's box is missing its border**

A box that shows no border in a Claude Code mod (a plugin that draws element trees from a `ui.render` hook) may have an unrecognized style name. Writing `'rounded'` is one such mistake; the valid spelling is `'round'`. The other recognized values are `'single'`, `'double'`, `'bold'`, `'singleDouble'`, `'doubleSingle'`, `'classic'`, `'arrow'`, `'dashed'`, and `'quote'`. Give one of them to the `borderStyle` prop of the `Box` element:

```js
borderStyle: 'round'   // border drawn
borderStyle: 'rounded' // no border
```